**Briefing for a team lead: the Brand Voice plugin**

*Origin.* Tribe AI (tribe.ai) built Brand Voice for Claude Cowork as a Cowork launch partner. The plugin is published in Anthropic's GitHub repository anthropics/knowledge-work-plugins, under `partner-built/brand-voice`.

*The argument for it.* The plugin's README claims that the brand knowledge that makes a company recognizable "rarely lives anywhere useful." Its illustrations are a deck from 2022, a Confluence page that no one has updated since the last rebrand, and the instincts of a few senior people. It argues that this knowledge gets lost when sales reps generate outreach with AI and new hires produce content in their first week.

*How it treats voice and tone.* Enforcement, the feature that writes content against the company's guidelines, holds voice constant and lets tone flex by context. A cold email, an enterprise proposal and a LinkedIn post differ in formality, energy and technical depth, and the plugin adapts these three automatically.

*Where people come in.* Some ambiguity is beyond what the plugin can resolve, such as documents that conflict, guidelines that are missing, or a stated brand that diverges from the practiced one. In those cases it surfaces open questions for team discussion. Each question comes with an agent recommendation, which the README describes as a "confirm or override" interaction.

*Current scope.* The README says that Brand Voice works at the individual level for now. Team-wide enforcement is described there as coming soon.